**Our dashboard groups tool calls by policy, but the oldest events end up in an "unknown" bucket. Is there a rule for classifying them?**

There is. Claude Managed Agents tool-use events recorded before the `evaluation` field existed lack that object, which is where the permission policy's name is normally found. Infer the policy from the top-level `evaluated_permission` instead:

| `evaluated_permission` on the old event | Read the policy as |
|---|---|
| `"allow"` | `always_allow` |
| `"ask"` | `always_ask` |

Age isn't the only reason the object can be missing. An event with `evaluated_permission: "deny"` and no `evaluation` is what the server produces when the agent names a tool that isn't enabled in the session. No policy was evaluated in that case, so don't assign it to either fixed policy.